**Matter workspaces in the Commercial Counsel plugin**

A lawyer in private practice, whether solo, at a small firm or at a large one, works for many clients at once, and what is learned on one engagement must not turn up in another. The commercial-legal plugin (the Commercial Counsel plugin) in Anthropic's claude-for-legal GitHub repository addresses this with a skill named `matter-workspace`. A matter workspace holds the context of one client or engagement apart from all the others. The skill is a thin file-management layer, so the separation comes from folders and files.

Everything lives under one root, `~/.claude/plugins/config/claude-for-legal/commercial-legal/`. At the top is `CLAUDE.md`, the practice profile that applies across the whole practice. Beside it is a `matters/` directory with one folder for each matter, named by the matter's slug, a short identifier such as `zenith-renewal`. Closed matters go into `matters/_archived/<slug>/`.

A matter's folder divides its contents by purpose:

- `matter.md` records the client, the counterparty, the matter type, the key facts and any overrides.
- `history.md` is a dated log of events, decisions, drafts and reviews.
- `notes.md` holds free-form working notes.
- `outputs/` is an optional subfolder for what skills produce on that matter.

Two instructions govern how Claude is to handle these files. The skill tells Claude never to read across matters unless the `Cross-matter context` setting in the practice-level `CLAUDE.md` is `on`. It also tells Claude to show the user what changed and get confirmation before writing.